The `/pre-meeting` skill in Anthropic's Claude for Financial Advisors plugin sorts insights by scope when the meeting-intelligence connector (for example Zocks) has an insights tool. Firm-level insights, meaning firm-wide trending topics, sentiment and referral opportunities, go in the prep document's Talking Points and are not folded into Since We Last Met. An insight or sentiment result from the same tool that is scoped to the household and tied to this client specifically is routed to Relationship Signals instead.